`match data.type:` is the dispatch step of a Python Flask route for Claude Managed Agents webhooks. It runs after the beta method `client.beta.webhooks.unwrap()` succeeds inside `try`/`except`; if verification raises, the route answers `"invalid signature", 400` instead. `alert_oncall` is your own function.

```python
try:
    event = client.beta.webhooks.unwrap(
        request.get_data(as_text=True),
        headers=dict(request.headers),
    )
except Exception:
    return "invalid signature", 400

data = event.data
match data.type:
    case "vault_credential.refresh_failed":
        alert_oncall(data.vault_credential_id)

return "", 204
```

The closing empty 204 response acknowledges the delivery.